**Q: When people say a Claude agent has "memory," do they just mean a bigger context window?**

They mean something different. As a context engineering strategy, memory is structured note-taking. The agent writes to persistent storage that sits outside the context window, which lets it track progress across tasks and across sessions without holding everything in active context.

Take a research agent that reads a corpus of documents over multiple sessions. It can write down its findings in one session and build on them in the next, because the notes survive between the two. Knowledge that has to last from one session to another is the problem memory is suited to. Anthropic's API offers a first-party implementation called the memory tool.